**My agent swaps its tool list partway through a beta tool runner loop. How do I keep doing that after upgrading the Anthropic SDK?**

In SDK releases that include the thread helper (Python `anthropic` 2.2.0, TypeScript `@anthropic-ai/sdk` 1.2.0 or later), the runner defaults to a message thread on platforms that support them. A message thread is a beta, short-lived server-side conversation, and its `system` and `tools` can't change between turns.

Either create a new runner, which means a new thread, for the change, or turn the thread off when creating the runner. With other arguments elided, Python:

```python
tool_runner(..., thread=False)
```

TypeScript:

```typescript
toolRunner({ ..., thread: false })
```

If the conversation carries over on models such as Claude Opus 5.6, leave out earlier `thinking` and `redacted_thinking` blocks to avoid a possible 400.